**Q: I'm fairly new to managing Claude for our company. I assumed Claude checks with a person before it uses a Microsoft 365 connector tool, whatever setting the tool has. Is that how it works?**

No, it depends on the tool's setting. According to Anthropic's Claude changelog notice on Microsoft 365 connector write tools, a tool set to "Always allow" may be used by Claude without asking anyone first. That includes use in "Automatically approve" mode and in some scheduled tasks. "Always allow" is a different setting from "Always ask", which is the one that unblocked, off-by-default write tools will gradually receive starting December 9 in eligible Team and Enterprise organizations that first added the connector before November 9.